A university's network manager fears one infected laptop becoming a campus-wide outage, and asks how often intruders spread or lock files under eSentire's watch. Anthropic's case study on eSentire, a managed detection and response provider that uses Claude in its Atlas platform, reports on both. Across nearly two million protected endpoints, attackers achieved lateral movement, meaning they reached a second device, in fewer than 0.5% of incidents. Ransomware encrypted files in less than 0.04%. According to the case study, every one of those cases was detected, so the open question was how fast the attack could be stopped, not whether it was found.